**Continue with Claude** is the choice that lets a new user sign up for your product while adding your connector from the Connectors Directory or a chat suggestion. It appears in a dialog box in Claude, as part of the signing in with Claude beta. For any given connector listing, that dialog box remains off until two things happen: you test it with your listing, and you ask Anthropic to turn it on.